Claude Models on Google Cloud (Google managed) still offers three retired Claude models: Claude Opus 4.1, Claude Opus 4 and Claude Sonnet 4. Bedrock is a second home for Claude Opus 4.1, making it the only one of these with exceptions on both clouds. Claude Sonnet 4.5 is retired too, and its exception is Amazon Bedrock (bedrock-runtime). The Model deprecations page gives retirement dates.